**Q: SSE has `Last-Event-ID` for picking up where a stream left off. I assume MCP over HTTP honors it if my connection drops?**

That assumption doesn't hold for revision 2026-07-28 of the Model Context Protocol (MCP). In that revision, the Streamable HTTP transport does not support resumable Server-Sent Events (SSE) streams via `Last-Event-ID`, so a client can't count on it to continue a dropped stream.

On this transport, closing a request's SSE response stream is itself the cancellation signal. For long-lived streams such as the `subscriptions/listen` response, servers are encouraged to send periodic SSE comment lines, like `:\r\n`, so that intermediaries or idle timeouts don't close the connection during quiet periods.